**Sorting themes and printed headings in the Slack plugin's `standup` command**

The `standup` command turns a user's recent Slack activity into a standup update. It lives at `partner-built/slack/commands/standup.md`, part of the partner-built Slack plugin in the GitHub repository anthropics/knowledge-work-plugins. The command uses one set of labels when it tells Claude how to categorize messages and a shorter set in the template for the finished text.

| Theme used for sorting | What belongs under it |
|---|---|
| What I worked on | Topics, projects or tasks the user discussed or contributed to |
| What I'm working on next | Mentions of upcoming work, plans or follow-ups |
| Blockers | Questions asked that went unanswered, issues raised, or explicit mentions of being stuck |

The printed update also has three parts, headed `*Done:*`, `*Doing:*` and `*Blockers:*`. Only the last of these repeats a theme's name word for word. A title line above them carries the user's display name and today's date. The full template is:

```
*Standup for <display name> — <today's date>*

*Done:*
- Item 1
- Item 2

*Doing:*
- Item 1

*Blockers:*
- None / Item 1
```

Each heading is followed by a bulleted list. The Blockers list differs from the other two in that the template shows "None" as a possible entry in place of an item.